**Q: We were approved to use our own encryption keys and our own storage bucket with the Claude API. Approval is permanent, so why would a request say "not approved"?**

Approval can be paused or withdrawn. The Messages API (`POST /v1/messages`) has two HTTP 400 codes for this:

- `cmek_not_approved` concerns customer-managed encryption keys.
- `storage_not_approved` concerns keeping data in a customer-owned storage bucket.

Either code appears when Anthropic has not approved the feature for the organization, project or user profile that the request applies to, or when Anthropic has paused or withdrawn its approval. The approval that matters is the one for whichever of those the failing request applies to. If you did not expect the error, contact Anthropic.